**What is WooCommerce Customer Support by Chatway? I saw the name while browsing Claude add-ons.**

WooCommerce Customer Support by Chatway is a plugin listed in the Claude marketplace on claude.com. Its listing gives the purpose in one sentence: "Manage WooCommerce customer support and sales inquiries with AI." That covers two kinds of incoming messages, support requests and questions about sales. The plugin does this work through Chatway conversations, and it comes with a Chatway connector and a set of six skills. The marketplace page has an "Add to Claude" button, and it sends readers who want more information to https://chatway.app.